An engineering manager wants results close to those of Anthropic's strongest model on bug-fixing work, without paying for it on every step. The advisor strategy addresses this. It allows a faster, lower-cost worker model, also called the executor, to call a more intelligent model to check its plan and evaluate its work. The executor is coached only when needed, and Anthropic said the method improves performance by a substantial amount. In its July 24, 2026 article on choosing a Claude model, Anthropic reported one example: on the SWE-bench Pro benchmark, Sonnet 5 with a Fable 5 advisor was within 10% of Fable 5's score at 63% of the price of using Fable 5 for the whole task. In that pairing, Sonnet 5 is the executor and Fable 5 the advisor.